`couldn't be found in the remote repository` and `couldn't find remote ref` are errors a session can fail with in a Claude Code self-hosted environment (public beta, Team and Enterprise plans). Search your git host for exactly the branch name in the message. Push the branch if it was never pushed, or restore it from its pull request if it was deleted after a merge. Retrying fails the same way until that is fixed. Then send the session a new message, or start a new session from a pushed branch. Before v2.1.314, the message said the branch `no longer exists on the remote`.